**Which groups can edit an artifact after a sharing change?**

*Our artifact sharing events keep showing the same group IDs in `write_group_ids`, even when nobody touched group access. Is the feed duplicating data?*

No, that is expected. In the compliance activity feed (`GET /v1/compliance/activities` in the Claude API), a `claude_artifact_sharing_updated` activity describes an update to an artifact's sharing settings. Its optional `write_group_ids` array lists the admin-managed groups, identified by `rbac_group_…` IDs, whose members hold edit access after the change. It reflects standing grants, the same way `read_group_ids` does for view access, so it shows the full current set rather than only the groups that changed. The array is empty when no group holds edit access. To see what changed, compare it with `previous_write_group_ids`, which lists the groups that held edit access before.